Both runs completed: the original prompt for a wedding-seating assistant and a rewrite that handles feuding relatives more carefully. The developer stored the rewrite's results in a directory called `rewrite-oct`. Now the header of the claude-api skill's full eval viewer says "1 variant", and there is nothing to compare.

A variant is one version of the app under test, and the report builder recognises variant directories by name. It accepts `baseline` and names of the form `v<N>`, such as `v1`. A directory called anything else is skipped silently, with no warning during the build, so the variant count in the header is the clue. The fix is to rename `rewrite-oct` to `v1` and run the report builder again on `.claude/hillclimb/<flow>/`. He then checks that the header shows the count he expects for baseline plus one variant.